**Customer experience and app lifecycle in Linked billing**

Claude Platform OAuth is a Beta Service from Anthropic. It is prerelease software, its endpoints, parameters and behavior can change during the beta, and it might not be suitable for production use. An application can offer it through two kinds of Claude button: one for signing in with Claude and one for Linked billing. The two buttons share a single design.

Linked billing has a customer side and a developer side, and a team that builds on it needs to know both.

On the customer side, the people who use an app with Linked billing see three things:

- an approval page
- spend caps
- emails

Anthropic describes all three in a guide titled "What your customers see". The guide is written for app developers, and its purpose is support: a developer who knows the approval page, the caps and the emails can help a customer who asks about them.

On the developer side, four actions apply to a Linked billing app. The developer can add test users to the app, publish the app, change it, or delete it. Anthropic covers these actions in the guide "Test and publish your app", which is specific to Linked billing.

The two guides answer different questions. A support agent whose customer asks about an email or a spend cap needs "What your customers see". An engineer who wants to add a test user, or to remove an app that is no longer wanted, needs "Test and publish your app".